**Owner role in revoking an MCP tunnel connect token**

An Owner, meaning either an Owner or the Primary Owner, is the person who revokes an old connect token for a Claude Enterprise MCP tunnel. The connect token is what the tunnel client reads at startup. The Owner opens the tunnel's page from **Organization settings > Tunnels** in claude.ai, identifies the token by its partial **Token** value, opens that token's three-dot menu, and selects **Revoke**. Ask for this only once no install uses the old token, since an install disconnects when its token is revoked.